A wedding planner, Oksana, has Claude build a spreadsheet comparing honeymoon destinations for a client. Afterward she opens the file and spends an hour shading high scores by hand and adding filter menus.

She can skip that hour in the Claude app by asking for each Excel feature by name in her prompt. Wording such as "add heat maps to show patterns" or "include dropdown menus for filtering" is enough. A heat map colors cells by score so that patterns stand out. Claude can add heat maps, frozen panes that keep headers visible during scrolling, data bars, dropdown filters, conditional formatting, clickable links, cell comments, formulas, charts and more. For the next client, Oksana writes: "Add heat maps to show patterns, include dropdown menus for filtering, and add cell comments explaining the ratings."